Logging both the effective settings and the lineage of a customized Claude Managed Agents (beta) session requires no extra lookup. The create response holds the post-override model, system prompt and other configuration in one object, and that same object still names the base agent and version. In Python, for a session created with `agent_with_overrides`:

```python
print(override_session.agent.model.id)
print(override_session.agent.system)
```

The object being read is `agent`, spelled `Agent` in C# and Go, and its `id` and `version` supply the link to the base agent.